The conflicts gate in the `/legal-hold` skill of Anthropic's `litigation-legal` plugin is described by the skill as unbypassable. Before issuing, refreshing or releasing a hold, Claude checks `_log.yaml` for the matter slug, the matter's identifier. If it is absent, Claude is told to refuse and send the user to `/litigation-legal:matter-intake`. Intake is the step that runs the conflicts check and writes the log row against which `last_refresh`, `next_refresh` and `released` are tracked.